Bash and text editor form the pair of client-side Claude API tools for shell and file work in a developer's own environment. With bash, Claude emits shell commands and the developer's harness (the code that executes tool calls) runs them. With text editor, Claude views, creates and edits files by way of the developer's implementation. Each of the two comes with a reference implementation from Anthropic.